`max_uses`, `citations` and `cache_control` are three web fetch settings that are not available in Managed Agents on Claude Platform. Web fetch itself, the tool that retrieves webpage and PDF content, is present in the agent toolset and on by default. Its `web_fetch` entry does accept domain lists (with no paths) and `max_content_tokens`.